**Turned on merge for managed sources. How do I know what got combined?**

Run `/status` inside the Claude Code CLI in a terminal on the machine in question and read the `Setting sources` line. When `managedSourcesBehavior` is set to `"merge"` and Claude Code has combined your organization's admin sources, that line lists `Enterprise managed settings` followed by a parenthesized list ending in `, merged`, such as `(remote + file, merged)`. The sources named there are the ones merged into the policy.

A lower-ranked source can still supply `env` variables without appearing in that list. Use a terminal for the check, because in the Claude Desktop Code tab `/status` opens a card that doesn't show the line. Merging and this display require Claude Code v2.1.242 or later.